Between 300 and 400 words is the length set for each key executive's biography, and six items go into it: time at the current company, years of industry experience, education and credentials, key accomplishments and track record, the last 2-3 prior positions with their companies, and current role and responsibilities. The requirement comes from the Management Research step of company research in the initiating-coverage skill, which Anthropic publishes on GitHub in anthropics/financial-services.